**Q: I review design decisions, and I always want to know where a number came from. How traceable are the scores in a study from the trade-study-report skill?**

Each one is supposed to be cited, cell by cell. The trade-study-report skill in the Claude for Manufacturing plugin says, "A score with no citation is an assertion." What the citation contains depends on the origin. A score taken from the variant manifest of the `design-space-explore` skill cites the variant ID and which `properties` or `analysis_results` field it came from. A score taken from a simulation report or test data cites the document and also the specific result within that document. Where a score rests on engineering judgment, Claude is told to say so explicitly.